**My understanding is that if the new code's output differs slightly from the old, the code-modernization plugin can approve that difference itself. Right?**

That's mistaken. The code-modernization plugin for Claude Code produces proof that modernized code behaves like the old code, and when that proof finds a difference, only a person can accept it. The tool never does. Acceptance is also given once per input, so a person signs off on the difference for each input where it appears. The plugin's 1.0.0 changelog puts it this way: a difference the proof finds "is accepted once per input by a person, never by the tool."